**One user turn with a screenshot, a question and help-center passages**

A support app may want to send Claude a customer's screenshot, the customer's question and several help-center passages it has already looked up. With the Messages API, all of this fits in a single user message. The screenshot travels as an image block, the question as a `text` block, and each passage as a `search_result` block, the block type for citable content with a source and title. A document block could be added too. The same mix inside a `tool_result` would fail validation, and Managed Agents does not accept `search_result` blocks in `user.message` events.